"Allow external sharing," applied by an Owner to a single artifact in a Claude Team or Enterprise organization, gives that artifact's owner the ability to share it with anyone who has the link. The permission reaches no further than the selected artifact. The organization-wide External sharing setting, which would let users share artifacts by link generally, remains off for every other artifact in the organization.